# Reviewer's reply to a proposal for a home-built sandbox

Your proposal has Claude write code that calls our catalog tools (the programmatic tool calling pattern) and runs that code in a container we operate. Three comments follow.

**The Claude-facing part is the easy part.** You note that the local prototype already works and that the prompt needs no change. That is expected. Running the code directly in the application and running it in our own sandbox look the same to Claude: it gets a code execution tool, reads a description of the available functions, and calls the tool with code. The two designs differ in where the code lands, either unsandboxed in our application or in a container with security restrictions.

**The estimate leaves out most of the work.** A self-managed sandbox gives us safe execution and full control over the environment, but it is complex to build and to maintain. We would own the infrastructure and the inter-process communication. The catalog tools also call external services, so we need a protocol for running those tool calls outside the sandbox. Please add it to the plan.

**Compare it with the managed feature.** Anthropic's programmatic tool calling is a managed form of this same sandboxed design. Container management, code execution and secure tool call communication are all handled by Anthropic. The environment is an opinionated Python setup, tuned for Claude along with its instructions, and it is safe and secure by default. We use Claude Opus 4.7 through the Messages API on the Claude API, which is a supported combination when the code execution tool is at `code_execution_20260120` or later. Please state which requirement the managed version fails to meet before we commit to building our own.